**Troubleshooting: a tool-using Claude agent slows down, forgets early material, or stops**

These entries apply to an agent that runs with no context management, so that tool results, reasoning and messages accumulate from turn to turn.

**Symptom: later turns take longer than early ones.**
Prefill latency, the delay from processing the context of a turn, scales with context length. Because old tool results are never dropped, each turn pays to process the whole pile that has built up so far.

**Symptom: the agent misses details from a document it read near the start.**
The document has not been removed from the context window. It now sits behind what may be hundreds of thousands of tokens of newer tool results, reasoning and notes, and it competes with all of that for attention. A 1M-token window, such as those of Claude Sonnet 4.6 and Claude Opus 4.6, does not prevent this burial.

**Symptom: the API rejects a request partway through the task.**
Check the model's window size. The Claude Cookbook's context engineering notebook (March 20, 2026) noted that earlier Claude models cap at 200K tokens. On them, the request that follows once context exceeds the limit is rejected, and the unmanaged agent stops mid-run.

**Diagnosis: identify what occupies the window.**
The same Python notebook iterates over the `messages` list and groups content by type:

| Content found | Counted as |
|---|---|
| `content` that is a string | User/task prompts |
| `tool_result` block | Tool results |
| `text` block | Agent reasoning |
| `tool_use` block, measured with `json.dumps` of its `input` | Tool-call records |

If tool results dominate and can be fetched again, tool-result clearing targets them: it drops old results and keeps the record that each call happened.